After hearing that his district's teachers get Claude for free, Principal Nguyen starts sketching a plan to give every eleventh grader a login for the spring research project. He asks the IT office how many accounts he can request for his classes.

Claude for Teachers doesn't cover that plan. It is for educators, not students, and student accounts aren't part of the offering. The program is free for verified US K-12 educators through July 30, 2028, whether they sign up individually or join an organization that their school or district sets up. When the IT office counts the people to include in the district's Claude for Teachers organization, it should count staff and leave the eleventh graders out. The teachers who run the research project can use Claude themselves for their own work on it.